**Can Claude already send mail or edit files for our members?**

If a Team or Enterprise organization first added the Microsoft 365 connector to Claude after November 9, 2026, the tools that send email, edit files, or otherwise change content are switched on by default. An earlier add date doesn't mean they are off: some of them, or all, may be on already, and looking at the setting of each tool shows which. The connector's content-changing tools are called write tools.